A developer writing an admin console for a university's Slack channels wants one error handler that shows staff a useful message and survives codes it has never seen.

The Claude Tag API (beta, header `anthropic-beta: experimental-claude-tag-2026-10-21`, Claude Enterprise organizations only) can put a code in `error.details.error_code` where one status has several causes. Two groups of codes map to statuses as follows:

- Access errors have status `403`.
- Settings and channel errors have status `400`, except `environment_not_found`, which has status `404`.

The handler matches the codes it knows and handles any unlisted code by its HTTP status. One wording detail helps when rewriting messages for staff: "place" means a channel or workspace, as in "this place runs on a restricted runner pool."